Cleaning up a tool definition can break a conversation that was working a moment ago. Say a developer replaces `nullable` with `anyOf` in a strict tool's schema and then sends the next turn of an ongoing Claude Sonnet 5.6 conversation. The schema now avoids the nonstandard keyword, yet the request can still return an error. The cause is that Claude Sonnet 5.6 counts a tool schema change in a running conversation as an edit to earlier turns, and those edits return errors by default on this model.